`eager_input_streaming` is a field on a user-defined tool definition in the Claude API. Set to `True`, it makes the tool's input stream as it is generated, which matters for large arguments such as a file's `contents`. In a Python manual streaming tool loop, every user-defined tool sets it at the top level, beside `name`, `description` and `input_schema`.

```python
tools = [
    {
        "name": "write_file",
        "description": "Write text to a file at the given path",
        "eager_input_streaming": True,
        "input_schema": {
            "type": "object",
            "properties": {
                "path": {"type": "string"},
                "contents": {"type": "string"},
            },
            "required": ["path", "contents"],
        },
    }
]
```